Priya is building a travel assistant with a dozen functions of her own, and she wants to know how many tokens their definitions take up before she sends a real request. The Claude API's beta token counting endpoint, `POST /v1/messages/count_tokens`, counts the tokens in a message, tools included, without creating it.

Her functions are client tools, meaning tools that her own code runs. Each one goes in the `tools` array with these parts:

- `name`: the name of the tool.
- `description`: optional, but strongly recommended.
- `input_schema`: a JSON schema (draft 2020-12) for the shape of the tool `input` that the model will produce in `tool_use` output content blocks.

Priya may leave out a description, but the recommendation is to write one for each function. This layout applies to client tools. Server tools, such as the web search tool, each have their own behavior.